**Troubleshooting entry: footnote links open the wrong document in a multi-turn Claude conversation**

*What you see.* An application on the Claude Messages API with `claude-opus-5-6` shows correct footnotes on the first turn. After a tool call returns further `search_result` blocks (content blocks that carry your text with a source and title), footnotes point to the wrong document or the lookup runs past the end of a list.

*Likely cause.* The code looks up `search_result_index` in the list of results from the most recent retrieval only. That integer is a 0-based position among every `search_result` block in the whole request, in order of appearance, across all messages and tool results. The count does not restart per message.

*Example.* The first user message holds two search results, which take indices 0 and 1. A later tool result returns three more, which take 2, 3 and 4. A citation with `search_result_index` 2 refers to the first result from the tool, whereas code that indexes only the tool's list would pick its third item.

*Fix.* Build one flat list of all `search_result` blocks in request order and index into that.

*Simpler fix.* A link may need no index at all. Each citation has `type` `"search_result_location"` and carries `source`, `title`, `cited_text`, `search_result_index`, `start_block_index` and `end_block_index`. The `source` string is the one you supplied on the original result, so use it as the link target or lookup key. The `title` also comes from the original result, but its type is string or null, so give the label a fallback.